# Upgrade notes: how lifecycle hooks differ by runner version

Operators of Claude Code self-hosted environments (public beta, Team and Enterprise plans) should match hook scripts to the runner version. Three versions matter for the `post-session` hook, which runs after a session's Claude Code process exits, and for `checkout`.

**Before v2.1.236.** When a runner released a session so that it could resume elsewhere, it always released first and ran `post-session` afterward.

**v2.1.236 and later.** The order follows the session's state. If the session is idle after a turn, has timed out at startup, or has finished its turn with only background tasks remaining, the runner stops the child and finishes the hook before letting go, so no user message can restart the session on another runner mid-hook. If the session is waiting for an answer to a prompt, for instance a permission prompt, release still comes first and a resume elsewhere can happen while the hook runs. These rules cover the idle timeout and the `--retire-at` time. Under a `SIGTERM` drain, the lease stays with the runner until the hook ends.

**v2.1.260 and later.** The same ordering rules extend to a session that reaches its `--kill-session-after-min` limit.

**v2.1.280 and later.** Ahead of `checkout` and `post-session`, the runner injects git settings as `GIT_CONFIG_COUNT`/`GIT_CONFIG_KEY_n`/`GIT_CONFIG_VALUE_n` pairs and git environment variables. The reason is that both hooks hold the session's access token while their git reads session-writable files like `~/.gitconfig` and `.git/config`. The injected values outrank all configuration files and touch only the hooks' git. Signing changes too: with `--configure-git`, hook commits are signed as the session, and without the flag `commit.gpgsign` and `tag.gpgsign` are `false`. Older runners injected nothing, and a hook commit under `--configure-git` failed without `-c commit.gpgsign=false`.